Reviewing a leak at a climbing gym chain, the admin finds a second problem. Besides the exposed connection credential, the certificate that the company's own install relies on has been cancelled, and Claude's calls to the membership tools are failing. The engineer wants to fix the certificate first.

For an MCP tunnel in Claude Enterprise, the order is the reverse. When a connect token (the credential a cluster or host connects with) has leaked and the install's certificate authority (CA) was also revoked, new connect tokens come first. The Owner creates one under **Connect tokens** for each cluster or host that used the leaked token, and the engineer deploys them. The revoked CA is replaced right after that. Calls keep failing until the CA is replaced. A CA whose key could be exposed must never be added again.